**Two Views of Claude at YMCA South Australia: A Comparison**

Anthropic's case study on YMCA South Australia, a nonprofit that adopted Claude for Nonprofits across its 65-site network, quotes two staff members. Their remarks on how AI work should be framed and on where the organization is heading address different levels of its use of Claude.

**Regan Marshall, IT Manager, on a single task.** Marshall's example was a custom skill for Children's Services risk assessments, documents that must satisfy legislation while fitting each physical site. What Marshall valued was that Claude acted as reviewer and coach. It examined the site director's draft and indicated what needed fixing, and it did not write the assessment. Moving "from writing a risk assessment with AI to writing feedback on a risk assessment" was, by Marshall's account, a significant moment, one that turned Marshall's thinking toward making AI work "more human-focused rather than result-focused."

**Devan Seamans, Head of Marketing and Technology, on the whole organization.** Seamans described both current results and direction. On the first, Seamans said Claude was "already proving what's possible with individual data exports." On the second, Seamans described a future in which Claude becomes "embedded infrastructure: a core part of how we operate, report, and serve our communities."

**How the views differ.** Marshall's comments look back at a change in how one task was defined and who remains responsible for doing it. Seamans's comments look ahead to Claude's role in operations, reporting, and community service. According to the case study, Claude already has a formal place in YMCA South Australia's organizational strategy for FY27–30, and a more integrated data foundation is part of that strategy.